Four charts in Task 4 of the initiating-coverage skill (equity-research plugin, anthropics/financial-services) are labeled mandatory and non-negotiable. They are chart_03, Revenue by Product/Segment, as a stacked area chart; chart_04, Revenue by Geography, as a stacked bar chart; chart_28, DCF Sensitivity Analysis, as a 2-way heatmap; and chart_32, Valuation Football Field, as a horizontal bar chart. DCF stands for discounted cash flow.